**Can I compare token use and cost across Claude Managed Agents sessions without writing a script?**

Yes, if you have the Developer or Admin role. Open the Console, choose **Managed Agents** -> **Sessions** in the sidebar, and you land on the session list of the session viewer. For each session it shows the ID, name, status, agent, tokens in and out, and cost. You can narrow the list by filtering on status or on created, and you can search by ID when you already know which session you want. For example, filter on created to see a recent batch of runs, then scan the input token, output token and cost values for outliers.